An application that wants two request hooks on one Anthropic SDK client supplies both while creating the client. Java and Rust chain calls: `.addInterceptor(first).addInterceptor(second)` and `.middleware(first).middleware(second)`. Go passes arguments with `option.WithMiddleware(first, second)`. The others take a list: `Handlers = [first, second]` in C#, `'middleware' => [$first, $second]` in PHP, `middleware: [first, second]` in Ruby and TypeScript, and `middleware=[first, second]` in Python. Despite the names handler and interceptor, all of these forms register SDK middleware.